Before opening a ticket, sort the issue into one of two groups. The first group is anything about the Google Cloud account, access, or billing, and Google Cloud Support takes it. The second is anything about Claude itself, such as a model question, an API error, or a rate limit, and Anthropic Support takes it. This split between two channels is how support is arranged for Claude Models on Google Cloud (Anthropic managed), where Anthropic runs the Claude API and you reach it through a Google Cloud project.